An infrastructure engineer named Adaeze is reviewing a colleague's migration setup. The colleague says that since certain commands are on a blocklist, no agent can possibly run them. She wants to know whether that claim holds.

It overstates what the Claude Code Migration Kit promises. The kit's deny rules, installed as `.claude/settings.json` from `templates/settings.json`, are described by the kit as "guardrails against accidental invocation inside loops, not a security boundary." The limit comes from how they work: they rely on pattern matching against commands, and a determined wrapper script can bypass pattern matching.

Adaeze can count on the rules for their stated purpose, which is guarding against a loop agent accidentally invoking something like `git reset` or an expensive build. She corrects the setup notes so that nobody treats the deny list as a security control.